**Q: The Linear × Claude Managed Agents bridge works on my laptop. Am I right that `.linear-tokens.json` shouldn't go to a server as is, and what else changes for production?**

You're right. The bridge writes that token file owner-only (`0600`) and replaces it atomically, which its guide in anthropics/claude-quickstarts calls enough for a laptop and not for a server. Replace it with a real secret store.

The guide recommends three more changes. Replace ngrok with a real deploy, such as Cloudflare Workers or Fly. For multi-instance deploys, move the in-memory `seenEventIds` Set and the pending OAuth `state` map to Redis or a database. Finally, narrow the Anthropic webhook endpoint's event subscription to exactly the events you handle.